**I do user research and someone told me Rally's MCP server only lets you look up participants. Is that all it does?**

No, participant lookup is only one of its capabilities. Rally's MCP server, offered as the rally-mcp plugin in the Claude marketplace, does let you search your participant pool using natural language. Its listing also says you can manage studies and interview sessions, access recorded transcripts and survey responses, and draft new studies through conversation. A researcher could therefore ask the assistant to find participants, review what people said in a recorded session, read survey answers, and then start drafting a follow-up study, all by talking to it.